**"Remember for this channel" in Claude Tag**

The phrase "remember for this channel" explicitly tells Claude Tag to save a rule for a Slack channel. A rule saved this way sets channel-wide behavior that applies to every thread, not only the thread of the person who wrote it.

```text
@Claude remember for this channel: keep replies short, and always include a link to the source.
```

The explicit wording matters because Claude usually doesn't keep preferences that are only mentioned in passing.